A speechwriting app chats through several outline rounds before producing the final text. Only that last call matters enough, its developer reasons, to carry a backup setting, so the earlier calls go without.

The setting is server-side fallback, requested through the `fallbacks` field of a Messages API call. The app also uses message threads, a Claude API beta (header `message-threads-2026-08-12`) where a create request stores the conversation and continue requests send just the new messages. Within one thread, `fallbacks` is all or nothing: it goes on every request or on none.

The decision therefore has to be made at the start. To have fallback on the final draft, include `fallbacks` on the `"thread": {"type": "create"}` request and on each continue request after it. Alternatively, run the outline thread without the field, then send the full conversation in a new create request that includes it.